**`reg-monitor`**

`reg-monitor` is a Claude Managed Agent template in Anthropic's anthropics/claude-for-legal repository, paired with the regulatory-legal plugin. It watches regulatory feeds, listed as the Federal Register, agency RSS and TR. Its steering event, the message sent to the agent's session to direct its work, has this form:

```
Check feeds as-of <date>, materiality: <threshold>
```

Three leaf workers (subagents called by the orchestrator) handle the job: feed-reader, materiality-filter and digest-writer. Of these, digest-writer alone has the `Write` tool.